A homeowners' association treasurer cuts item four from a numbered list of bylaws as a revision, makes a clean copy, and sees a blank bullet where it stood. Anthropic's docx skill describes this. Its LibreOffice-based script accepts all tracked changes:

```bash
python scripts/accept_changes.py in.docx out.docx
```

Accepting a deleted paragraph mark should join that paragraph to the one below, so a fully deleted paragraph vanishes, and Word does this. `accept_changes.py` joins them correctly except when the deleted paragraph is followed by an empty spacer paragraph, and `pandoc --track-changes=accept` never joins them. When they fail, both strip the text but leave the emptied paragraph, which reads as a stray empty bullet if it was auto-numbered. That bullet is an artifact of the view, not a document defect, so the skill says to check paragraph deletions in the XML.